**A 400 from the Gateway for a non-string model value**

A request that reaches the Gateway with its model given as something other than a string receives a 400 and is not forwarded. Claude Code 2.1.221 brought in this rule on August 4, 2026, replacing the earlier practice of passing such values along. The check is the Gateway's validation of the `model` field.